A health information manager at a regional hospital keeps two browser tabs and a dog-eared code book open whenever she drafts coding guidance with Claude, because she wants every diagnosis and procedure code checked against the current code set. The ICD-10 connector, listed in Claude as "ICD-10 Codes", fits this need. It gives Claude access to the 2026 edition of ICD-10-CM diagnosis codes and ICD-10-PCS procedure codes. With it connected, she can ask Claude to search for codes, validate them, and explore the coding hierarchies that HIPAA-compliant billing and clinical documentation require. A request such as "Search for diagnosis codes related to hypertension with chronic kidney disease" is one starting point. The integration relies on Claude's ability to use remote connectors, so she adds ICD-10 Codes as a connector before asking.